**I've used `Stop` hooks in Claude Code settings files for ages. Can a mod listen for those same events, and under what name?**

It can. A mod handles a settings hook event (the events that hooks in settings files respond to) by adding the `classic.` prefix to the event's name. `Stop` becomes `classic.Stop`, and `PreToolUse` becomes `classic.PreToolUse`:

```javascript
on('classic.Stop', async ($, e, next) => {
  return next(e)
})
```

Returning `next(e)` passes the event on, so the `Stop` hooks in your settings files still run.

One exception affects organizations: on a Team or Enterprise login or a managed machine, Claude Code's built-in guard skips `classic.` hooks in a mod you install by default.